**A vault credential is the only MCP login in Claude Managed Agents**

A vault credential of type `mcp_oauth` or `static_bearer` authenticates an MCP (Model Context Protocol) server in Claude Managed Agents, and nothing else does. Its `mcp_server_url` must match the server. When the agent connects to that URL, the token is injected automatically. Tokens of type `mcp_oauth` are also refreshed automatically, using the standard OAuth 2.0 `refresh_token` grant. The vault is attached through `vault_ids` when the session is created:

```json
{
  "agent": "agent_abc123",
  "environment_id": "env_abc123",
  "vault_ids": ["vlt_abc123"]
}
```